**An on/off toggle that fails every time**

A brewery chain's internal dashboard has a switch beside each supplier site that Claude can reach from Slack. Flipping it sends only the new setting, `{"action": {"type": "block"}}`, and the response is a bare `400` with no error code to look up.

Each switch controls a domain entry, a rule in a Claude Tag Bundle that allows or blocks matching requests. The Claude Tag API (beta, Claude Enterprise organizations only) normally lets an update omit fields, but a change between allow and block is the exception. The `ports`, `methods` and `path_patterns` fields of `match` must travel in the same request as the new `action`, in either direction. This body for `POST /domains/{domain_id}` makes an allow entry block every request to its hosts:

```json
{
  "match": {"ports": null, "methods": null, "path_patterns": null},
  "action": {"type": "block"}
}
```